**Letting one named worker call the Claude API**

An invoice-parsing service runs on EKS as the Kubernetes service account `inference-worker` in the namespace `inference`. Its developer wants that worker's token accepted by the Claude API and mapped to an Anthropic identity.

A Workload Identity Federation rule expresses this mapping. It matches the token's Kubernetes `sub` claim and the Anthropic audience:

```json
{
  "name": "prod-inference",
  "issuer_id": "fdis_...",
  "match": {
    "subject_prefix": "system:serviceaccount:inference:inference-worker",
    "audience": "https://api.anthropic.com"
  },
  "target": { "type": "service_account", "service_account_id": "svac_..." },
  "workspace_id": "wrkspc_...",
  "oauth_scope": "workspace:developer",
  "token_lifetime_seconds": 3600
}
```

`issuer_id` refers to the cluster's registered federation issuer. The `subject_prefix` value follows the Kubernetes convention `system:serviceaccount:<namespace>:<service-account-name>`. `target` names the Anthropic service account, while the remaining fields set the workspace, the `workspace:developer` scope and a token lifetime of 3600 seconds. He can enter these values in the Claude Console wizard or send them to the Admin API.